**Worked example: one material request through the Unreal Engine Skills plugin**

A developer wants a new material instance and is using Claude Code with the Unreal Engine Skills plugin, which controls Unreal Editor over the Model Context Protocol (MCP).

Preparation comes first. The developer confirms in Unreal Editor that the `ModelContextProtocol` plugin and the `AllToolsets` plugin are both enabled, then types the following into the console to start the MCP server:

```
ModelContextProtocol.StartServer
```

With the connection made, the developer writes a plain-language request, here one of the examples from the plugin's marketplace listing: "Create a new material instance from M_Base with roughness set to 0.3".

The plugin works through its discover-and-dispatch workflow, which has three steps:

1. It lists the available toolsets, the groups in which the editor's tools are organised.
2. It describes their schemas.
3. It invokes tools with validated arguments.

A later request in the same session might be another of the listing's examples, such as "Add a Niagara emitter to the campfire actor" or "Run the automation tests for the inventory system". The plugin's built-in safety rules govern how such work runs. Execution is serial in order to avoid game-thread deadlocks, and compilation wait guards are enforced. If the developer moved on from a single material instance to a bulk change, the remaining rule would come into play: the plugin enforces a save before the bulk change and another save after it.